The manager of a community theater wants online rehearsals with messaging, a cast list, replaceable backdrops and, if possible, saved copies and subtitles. He asks the freelancer building the site where these are switched on and whether any cost extra.

In the Zoom Video SDK UI Toolkit, feature configuration uses the `featuresOptions` structure. The ui-toolkit skill of the partner-built Zoom plugin in Anthropic's knowledge-work-plugins repository says it covers audio/video options, chat, users, settings, virtual background, theme customization and view modes. It also covers recording and captions, which are paid features, so the saved copies and subtitles are the items that affect the theater's budget.

The structure sits inside the config passed to `joinSession`:

```javascript
const config = {
  videoSDKJWT: "YOUR_JWT",
  sessionName: "test-session",
  userName: "User",
  featuresOptions: {
    video: { enable: true },
    audio: { enable: true }
  }
};
```